On a busy Saturday, a shoe store associate is asked whether a boot comes in a wider size and whether another branch has it. Her store director wants the staff's AI training to prepare them for moments like this and is deciding what to teach.

Anthropic's Enterprise AI Transformation Guide for Retail says frontline teams, meaning store associates, customer service reps and content creators, should master AI as a daily tool. The guide lists four skills: using AI-powered product information and inventory lookup, partnering with chatbots to handle routine inquiries, generating on-brand content, and understanding when technology enhances versus replaces human judgment. The boot question falls under the first skill, and the director can cover all four in the training plan.